A developer at a medical device startup is studying how to build a long, multi-step workflow for Claude. His worry is that loading every instruction file at the start will leave too little room for the real work.

Anthropic's clinical-trial-protocol-skill, in the anthropics/healthcare repository, has a rule for this. The skill splits protocol writing into subskills, which are separate instruction files, one per step. It tells Claude: "Do NOT pre-read subskill files". Each one is to be loaded on demand, only when its step executes. The stated reason is that pre-reading all subskills wastes context and memory.

The skill also covers interruptions. Its workflow automatically handles resuming from existing waypoints, the files in which the skill saves its analysis data. The developer can copy both ideas: load instructions late, and save progress to files.